**Questions and answers on the skills in AWS Startups Solution Architecture**

*Which skills does the plugin include?*
The AWS Startups Solution Architecture plugin in the Claude marketplace includes six. In alphabetical order they are agentcore-patterns, cost-regression-check, hcls-stack-check, multi-tenant-isolation, self-hosted-llm-batch-inference and self-hosted-llm-serving.

*What does hcls-stack-check take as input?*
Its input is the resource inventory of an AWS account. The inventory can come from a live AWS Resource Explorer pull, or it can be a local export.

*What does hcls-stack-check report?*
For every resource it gives two facts. Among them is whether that resource's service is on the HIPAA Eligible Services list that AWS publishes.

*Which skill covers offline inference?*
That is self-hosted-llm-batch-inference. It is written for a startup with no dedicated machine learning (ML) platform team that needs offline inference on a recurring basis and can tolerate latency. The model in scope is a self-hosted generative language model of 1B to 8B on AWS.

*Which skill covers serving a model online?*
The decision whether to serve an open-weight or fine-tuned large language model (LLM) online belongs to self-hosted-llm-serving. Two financial conditions describe the startup it is meant for: a fixed cost ceiling pays for each GPU replica, and the company cannot commit to capacity for years.